**Decision guide: which way should Claude reach outside functionality?**

Tool use on Claude Platform (also called function calling) lets Claude invoke functions that you define or that Anthropic provides. Choosing an approach mostly means deciding who runs the code.

*You want Anthropic to handle execution.* Look at the server tools, which include `web_search`, `web_fetch`, `code_execution`, and `tool_search`. They execute on Anthropic's infrastructure and you see their results directly, except when Claude calls one in the same parallel group as a client tool of yours.

*You want Claude to call your own function.* Define a client tool with an `input_schema`. Claude returns a structured call, your application runs it, and you send the result back.

*You want `bash` or `text_editor`.* Anthropic defines the schemas for these two, but they are client tools all the same. Plan for your application to carry out each operation that Claude requests.

*You have client tools but prefer not to write the request and reply cycle.* Use the tool runner in the Claude SDK. It executes your tools and returns their results to Claude automatically, replacing the handwritten exchange of `tool_use` blocks (Claude's calls) and `tool_result` blocks (your answers).

*Your tools sit behind a Model Context Protocol (MCP) server.* The MCP connector is the Claude Platform feature for connecting to MCP servers. If you would rather build your own MCP client, the Model Context Protocol guide at https://modelcontextprotocol.io/docs/develop/build-client explains how.